Companies that use more than one identity provider are now supported when they manage their Claude organizations from one place. That support arrived in the same Claude changelog entry in which Anthropic took centralized management out of beta and made it generally available. Centralized management is the arrangement in which a parent organization handles domains, single sign-on and directory sync for the organizations under it.